A wine merchant has Claude write tasting notes for each new bottle, and the developer wants the merchant's approval of the automated scoring before running hundreds of cases. The developer's plan is to describe the results in a chat message.

The `/claude-api build-eval` workflow, which builds an eval (test inputs, a way to run the app, and a way to grade each output) for a Claude-powered app, approves the grading method through a pilot. The grader runs on a handful of cases, five for example, and the results are rendered into `report.html`. The merchant opens each case there and compares its grade with their own judgment, answering the question "Would you have scored any of these differently?" That review happens in the report and not in a chat summary, because the merchant needs to read the notes and grades themselves.